**Q: I'd love for Claude Code to notice when my build finishes and just start on the next step. Is that possible, and is it safe to leave running?**

MCP events do this. If a connected Model Context Protocol server offers an event, such as a finished build, Claude can subscribe to it and begin working when it arrives. The feature requires Claude Code v2.1.345 or later, and it is in public beta, so it may change.

Safety depends on the server. Subscribe only to events from servers you trust. An event can carry text that other people wrote to steer Claude, known as prompt injection, among other risks. Claude can act on an event with your current permissions while you're away.